**Checklist: labeling a dashboard built on Security posture results**

A dashboard that shows responses from the Claude Compliance API endpoint `GET /v1/compliance/organizations/{organization_id}/security_posture` can mislead readers through its captions alone. Check these labels before release.

**The timestamp.** Show `evaluated_at` as "Evaluated at." The endpoint evaluates all controls during the call, and this field is the time of that call. A caption such as "Last modified" would be wrong, because the field does not describe when a setting was edited.

**The refresh button.** Each press produces a new evaluation, so calling the data fresh is accurate. Add a line warning that a change from the last few minutes might be absent, or an administrator who has just switched a setting may assume that the edit was lost.

**The change marker.** When a control differs from the previous response, write "Result changed." Do not write "Setting changed." The difference may have another origin: an end date arrived, or Anthropic changed a recommended value.

**The accepted-risk badge.** An accepted risk that is in effect makes a control count as `passed`, as in this abridged entry:

```json
{
  "id": "directory_sync_enabled",
  "status": "failed_check_accepted_risk",
  "rating": "passed",
  "current_value": "Off",
  "desired_state": "On"
}
```

Draw the badge from the newest response every time, and do not carry it over from an older one. The acceptance is tied to how the current value is worded: should Anthropic reword that value, the accepted risk on it is not in effect. Displaying `current_value` beside the badge lets readers see such a rewording for themselves.